Handing an entire workflow to an AI and then testing whether its result is trustworthy is a skill life scientists can learn on Claude Academy. So are requesting checkable answers that show their code, assumptions and sources, and getting analysis help on sensitive data while keeping that data unshared. All three are taught in the beta course AI Fluency for Scientists.